**I spotted a `tags` object in a chat response. Who sets that, and is it a history?**

Users set it, and it shows current values only. Tags are key-value labels, such as a cost code, that users can put on a claude.ai chat that isn't in a project. The feature is available to eligible Claude Enterprise organizations. The Compliance API returns the object from both List chats and Get chat messages, mapping each tag's key to its present value:

```json
"tags": {"cost_code": "CC-4410"}
```

A chat without tags has `{}`. Tagging isn't limited to chats: users can also set tags on a local session or a remote session.